Priya runs account strategy at a small agency and spends her afternoons copying text from a Claude chat window into slides, then fixing every box by hand. She wonders whether Claude can work inside the presentation itself and whether her subscription covers it.

Claude for PowerPoint fits this need. It is an add-in, meaning an extension that runs within PowerPoint, and it brings Claude into the presentation workflow so that decks can be built and edited where they live. It is generally available on the Pro, Max, Team, and Enterprise plans. Priya's agency is on the Team plan, so she qualifies, and a freelancer she works with who holds a Pro subscription qualifies as well. Both install the add-in, open PowerPoint, activate it, and sign in with their Claude accounts.